**Getting a self-serve Claude Enterprise team working again**

Two events can cut off usage for a self-serve Claude Enterprise organization: the credit balance that everyone draws from hits zero, or spending reaches a configured spend limit. The remedies are buying more credits and setting the limit higher. Both actions are available to Owners, Primary Owners, and custom roles holding the "Can manage" level of the Billing permission, and both are carried out in Organization settings > Usage.